For a tabletop game companion, a developer is hand-writing HTTP requests to Claude Managed Agents, the beta feature in which each run of an agent is a session. Her routing rule picks a beta header by keyword: any request involving a memory store gets `agent-memory-2026-07-22`. She now needs to attach a memory store to a campaign's session, and the rule would choose the memory header.

The rule should go by endpoint instead. `agent-memory-2026-07-22` replaces `managed-agents-2026-04-01` on memory store endpoints only. Attaching a memory store to a session is a session call, so it still uses the general Managed Agents header:

```
anthropic-beta: managed-agents-2026-04-01
```

The Anthropic SDK makes the same distinction automatically. Calls under `client.beta.sessions.*` carry `managed-agents-2026-04-01`, and calls under `client.beta.memory_stores.*` carry `agent-memory-2026-07-22`.